An MCP prompt interface is the part of an AI application where users find and run prompts, the reusable templates that Model Context Protocol (MCP) servers provide. Its key design principles include four points. Available prompts should be easy to discover. Each prompt should have a clear description of what it does. Entering arguments should feel natural and include validation. The template underlying the prompt should be displayed transparently.